A delivery drivers' association runs an insurance chat based on Anthropic's Python support chatbot for `claude-opus-5-6`. The developer offered Claude a second function for roadside assistance prices, and testing now ends in "An unexpected tool was used".

That message comes from `handle_tool_use`, the method that runs whichever tool Claude names during client-side tool use on the Claude API:

```python
def handle_tool_use(self, func_name, func_params):
    if func_name == "get_quote":
        premium = get_quote(**func_params)
        return f"Quote generated: ${premium:.2f} per month"

    raise Exception("An unexpected tool was used")
```

It knows one name, `get_quote`, and raises for any other. The association's new tool therefore needs its own branch here as well as an entry in the `TOOLS` list.

The existing branch shows what to return. It formats the premium with two decimals and a period, so 100 becomes "Quote generated: $100.00 per month". That readable string is the content of the `tool_result` block that carries the output back to Claude.